Answers drawn from a search of the web, with citations to the results behind them, come from one feature of Claude Platform: the web search tool. A research assistant that reports on recent quantum computing breakthroughs could use it through the Python SDK:

```python
client = anthropic.Anthropic()

response = client.messages.create(
    model="claude-opus-5-6",
    max_tokens=4096,
    messages=[
        {
            "role": "user",
            "content": "Search for recent quantum computing breakthroughs",
        }
    ],
    tools=[{"type": "web_search_20250305", "name": "web_search", "max_uses": 10}],
)
```

Searches run in a loop on the server side. On a long-running turn, the API might pause that loop and return the stop reason `pause_turn`, and the application then continues by sending the paused content back as an assistant message.